Users who installed a Claude Code plugin from your own marketplace, the JSON catalog you host, don't receive new releases automatically by default. They get a release by running `claude plugin update` in their shell. To have that same refresh and install happen for them, on a delay after a session starts, they turn on a setting that each user controls per marketplace. The setting is called auto-update, and it starts out off for an author's own marketplace.